**A leftover API key in the upgrade terminal**

An operator may have exported an API key, an auth token or a base URL in the same shell where the Compose commands for a self-hosted Claude Managed Agents upgrade will run. Docker Compose would forward those values to the server, which would apply them to its model calls. Clearing the variables first avoids this:

```bash
unset ANTHROPIC_BASE_URL ANTHROPIC_API_KEY ANTHROPIC_AUTH_TOKEN
```